Two copies of a calendar backend serve a dance studio's scheduling assistant: a test server that already has a public-sharing action and a live server that does not yet. The developer wants that action off everywhere and wonders whether separate settings are needed to avoid errors on the live one.

One toolset definition is enough. In the MCP connector, a beta Messages API feature for remote Model Context Protocol (MCP) servers, the `configs` object of an `mcp_toolset` maps tool names (keys) to configuration objects (values). The API accepts a key for a tool that the server lacks, because a server's tools can change.

```json
{
  "type": "mcp_toolset",
  "mcp_server_name": "google-calendar-mcp",
  "configs": {
    "share_calendar_publicly": {"enabled": false}
  }
}
```

The same tolerance means a misspelled tool name is not rejected either, so keys should be compared with the server's real tool names. `mcp_server_name` gets no such leniency and must match a server in `mcp_servers`.